**Sending a web search result as input**

A web search result passed as input to the Claude API beta Messages endpoint has a `type` of `"web_search_result"`, an `encrypted_content` string, a `title` and a `url`. The `page_age` field may be left out, and when present it holds a string or null.

```
type: "web_search_result"
encrypted_content: string
title: string
url: string
page_age: optional string or null
```

This input shape is named `BetaWebSearchResultBlockParam`. It differs from its counterpart, `BetaWebSearchResultBlock`, in that the latter lists `page_age` as a string or null without marking it optional.